# Troubleshooting: the CA fingerprint is empty or unknown during an MCP tunnel cleanup

**Applies to:** MCP tunnels in Claude Enterprise, including research preview tunnels on release 3.0.0 or later.

**Symptom.** You are listing the certificate authorities (CAs) that the tunnel's installs use, so that an Owner can revoke an unused one. An install that has connected to this tunnel at some time prints nothing, or prints a fingerprint that the Owner can't find under **Certificates**.

**Meaning.** The printed value doesn't settle what that install uses. Its proxy can rely on an old CA that the command doesn't print. The same doubt arises when a CA replacement failed or is unfinished, or a CA was lost, and some proxy, including one on an added host, might still serve the old server certificate.

**Fix.**
1. Find the old fingerprint in your records and add it to the in-use list.
2. Without a record, revoke nothing and contact your Anthropic account team. A wrong guess makes requests fail immediately on any install that uses the revoked CA, until an Owner re-adds it or you replace it.
3. Confirm that no replacement is under way. One that stopped at the limit of two CAs doesn't count.
4. Run a tool call test on each install against the CA that stays. Skip the test for an install that serves no requests or whose CA is revoked or expired, but keep its CA on the list.

**The reverse symptom.** If **Certificates** shows a CA that nobody can account for, also follow the response for a compromised tunnel, even if the Owner already revoked it. A single entry for a CA that an install lost is considered accounted for, except when its key could be exposed.